Choosing a Claude model for an insurance-quote chatbot, a developer wants to be sure the pick works with the feature that stores encrypted conversation copies in the team's own Google Cloud buckets. His workaround so far has been asking colleagues in chat which models they think qualify.

The feature is Enterprise Frontier Safeguards (EFS), in beta on Google Cloud's Agent Platform. Google publishes both the supported models and the enrollment steps in its own EFS documentation, at https://docs.cloud.google.com/gemini-enterprise-agent-platform/models/partner-models/claude/enterprise-frontier-safeguards. That page replaces the guesswork. It is not the whole setup, though: access to EFS and the setup guide come from the Anthropic account team, and EFS covers only the endpoints and models that this guide lists. Batch prediction isn't covered.